Retrieving an agent from a shell does not require looking up which `anthropic-beta` header the Claude API expects, because the Anthropic CLI (`ant`) supplies the correct one on its own. The same holds for sessions, environments, deployments, vaults and memory stores, which are all beta resources. You reach them by writing `beta:` in front of the resource name, as in `ant beta:agents retrieve --agent-id agent_01...`. For the case where a different header value is wanted, `--beta <header>` overrides the automatic one.